**Provider 403 after a token exchange (Claude Tag)**

A 403 from an AWS or Google API that carries the provider's own error body is a refusal by that API, not a failure of Claude Tag's federated agent access. The token exchange succeeded, and Claude called the API with the credential it received. This differs from an error whose reason begins "request blocked". The API refuses for reasons such as these: the role or identity lacks an IAM permission for the action, the Google API needs an OAuth scope of its own, or a VPC Service Controls perimeter prohibits the request.